**Is every tool in the TheySaid plugin for Claude about tests, projects or results?**

Not every one. TheySaid is a Claude marketplace plugin for AI-powered usability testing, and most of its tool names refer to tests, design snapshots, projects, questions or responses. It also provides five tools with other names: `company_data`, `contact_list`, `contact_detail`, `org_documents` and `ping`. Two of those names refer to contacts, one to company data and one to an organization's documents, while `ping` stands on its own. They appear in the same tool list as testing tools such as `launch_usability_test` and `get_test_results`.